**My Glean API call is sending back a web page instead of JSON. I suspect I've put the wrong host in my base URL. Plausible?**

Very plausible. The Glean API reference in the enterprise-search skill, from Anthropic's claude-tag-plugins repository, says an HTML body rather than JSON almost always means `GLEAN_BASE_URL` points at the web UI host instead of the API/backend host. This holds on any status code, so the HTML itself is the clue. `GLEAN_BASE_URL` is the variable that prefixes every request, as in `${GLEAN_BASE_URL}/rest/api/v1/search`. Set it to the API/backend host and send the request again.